Two messages about a verified but unlinked Azure subscription allow another link attempt in Claude Platform's Verification Portal, provided that your own customers don't use Claude through your product. For “No Claude usage found in Microsoft Foundry for this subscription”, deploy a Claude model if the subscription has none and link again; if one is already deployed, contact your account team. For “Claude usage in this subscription is already linked somewhere else”, link once more, and contact the account team if the message repeats.